**Limiting what a manipulated page can trigger**

Everything a live webpage supplies to Claude is untrusted input, and some browser actions raise the stakes if that input is manipulative. Sending files to a form is one such action; running script in the page is another. Claude's browser use tool (`browser_toolset_20260801`) therefore withholds both by default. An application that has implemented the action, and whose task depends on it, can opt in member by member, for instance with `"configs": {"file_upload": {"enabled": true}}`. The two member names to look for are `file_upload` and `javascript_exec`.